**Q: Where does Claude Code unpack a plugin's `.mcpb` file? I remember a `.mcpb-cache` folder inside the plugin, and our plugin folder is read-only.**

Your memory describes the older behavior. Claude Code 2.1.325 (November 13, 2026) moved the unpacking of plugin MCP bundles, meaning `.mcpb` and `.dxt` files, to a location under the plugins directory instead of `.mcpb-cache` in the plugin's own folder. The purpose was to let read-only plugin folders load, which is your case. One side effect came with the move: a bundle that is fetched by URL downloads again, one time. Seeing that single repeat download after updating is expected.